Background compaction carries two capacity costs on the Claude API, where it is in beta. One concerns rate limits: the compaction request, which produces the summary, counts like any other request, and the application has two requests open at once while it runs. The other concerns the context window: the conversation stays on its full history and keeps growing until the summary is swapped in. An application should start the compaction request early enough that the window still has room for the turns arriving in the meantime.